A recruiting startup built a lean agent on Claude Managed Agents to draft job postings. To keep it minimal, the developer created the agent without any built-in tools. She then attached saved notes on each hiring manager's tone preferences, but the agent has no way to open them or add to them.

Those notes sit in a memory store, a beta feature that keeps text documents across sessions. A store is mounted as a directory in the session's sandbox, and the agent works with it through ordinary file tools, the ones it uses everywhere else on the filesystem. The agent toolset is required for those reads and writes.

The fix happens at agent creation: she enables the agent toolset there, then starts a session with the store attached. Amazon Bedrock follows another model, where service-run memory tools replace the mounted directory.